**With the Messages API I'd append a `role: "system"` message to steer Claude partway through. What's the Managed Agents equivalent, and does it wear off after one turn?**

Managed Agents takes the instruction as an event: send a `system.message` event. It doesn't expire after a single turn. The instruction applies to the turn you send it in and to all later turns, so a note such as "answer in Spanish from now on" needs to be sent only once.

Editing the agent's configuration is not an alternative route. The agent's own `system` field cannot change during a session, which makes the `system.message` event the way to add a system instruction while a session is underway.